An IT administrator added a line to the lab machines' shell startup file so that Claude Code would compact conversations at a fixed size. It has no effect, and users report a warning that quotes the value and includes these words:

```text
isn't a usable size, so Claude Code ignores it
```

The value belongs to `CLAUDE_CODE_AUTO_COMPACT_WINDOW`, the environment variable for the auto-compact window, which is how full the context window gets before compaction. Because Claude Code discards the value, each session falls back to a window from the `--autocompact` flag, the `/autocompact` command or the `autoCompactWindow` setting. Where none of those is set, the default applies.

She can clear the warning in two ways: put in a number, or remove the variable.

```bash
export CLAUDE_CODE_AUTO_COMPACT_WINDOW=200000
# or
unset CLAUDE_CODE_AUTO_COMPACT_WINDOW
```